**Detecting a refusal without reading the error text**

Bea runs batch jobs through the Claude Agent SDK for TypeScript and retries the failures. Retrying a refused request is pointless, so her code scans error messages for certain phrases to separate refusals from other errors. The phrase list is fragile, and her script for reviewing past sessions duplicates it.

Version 0.3.162 made refusal error messages carry `stop_reason: "refusal"` and `stop_details`, both on the assistant message and in session transcripts. SDK consumers can use them to detect refusals without text-matching the error content.

Bea deletes the phrase list. Her live handler checks whether the assistant message's `stop_reason` equals `"refusal"`, skips the retry when it does, and stores `stop_details` with the job record. Her review script makes the same check against session transcripts. The fields require version 0.3.162 or later.